A stage-lighting app lets a director type "warm wash, half brightness" and has Claude call a function that sets the fixtures. The function expects a channel number, an intensity and a colour name in a fixed structure. Worried about a malformed call mid-show, the developer has written a checker that rejects any input with the wrong shape and asks again.

Claude Platform has a feature for this requirement: strict tool use. It enforces JSON Schema compliance on Claude's tool inputs, meaning the arguments Claude passes when it calls a tool. JSON Schema is a format for describing the structure that JSON data must have.

The developer describes the channel, intensity and colour fields in the tool's schema and applies strict tool use so that Claude's inputs comply with it. Whether half brightness suits the scene is a separate question, since the feature concerns compliance with the schema.